`/litigation-legal:customize`, in Anthropic's claude-for-legal repository, illustrates downstream effects of profile edits with three examples. Changing side from mixed to defense-only means `/matter-intake` stops asking the plaintiff-side questions, while `/demand-draft` still works for defense-side pre-suit demands with a different starting frame. Tightening the high-risk threshold in risk calibration routes more inbound demands and subpoenas through `/matter-briefing` and `/oc-status`. Adding a new standing outside counsel (OC) for IP matters leads `/oc-status` to include that firm in weekly sweeps for IP-tagged matters.